A novelist's plotting assistant tracks remaining room in a long session by adding up the words visible on screen. The estimate keeps running optimistic, and it shifted again when the developer tried another model.

The tally leaves out thinking, the reasoning Claude can do before it answers on Claude Platform. Thinking counts against the context window, the space that holds the conversation. In the Messages API that reasoning comes back as thinking blocks, and earlier blocks stay in the conversation and count as input, even though the response omits their text by default. Which earlier blocks are kept depends on the Claude model, so a figure measured on one model shouldn't be assumed for another.

He should look up what his chosen model keeps and budget for it. When sessions grow long, thinking block clearing frees the space that earlier blocks take.